**A personal Claude Tag channel in Slack**

A personal Claude Tag channel is a Slack channel whose only members are you and Claude. Claude Tag, which is Claude working in Slack where you mention it as `@Claude`, treats this channel the same way it treats any other. The channel is meant for work that has no home in a specific team's channel. Typical contents are half-formed questions, digests prepared for you personally, and the things you told someone you would do.